**Cleaning up too much**

After Claude Code warned her about `Write(docs/**)`, a DevOps lead named Ingrid prepared a search-and-replace to rewrite every permission rule mentioning `Write` or `Glob` across her team's settings files.

That sweep would be wider than necessary. The "is not matched by file permission checks" warning concerns only rules that pair `Write`, `NotebookEdit`, `MultiEdit` or `Glob` with a path, because Claude Code checks file permissions against `Edit` and `Read` rules alone. A bare tool-name rule, meaning just the name with no parentheses or path, is matched at the tool level and produces no warning.

```text
Write            leave as is
Glob             leave as is
Write(docs/**)   change to Edit(docs/**)
Glob(docs/**)    change to Read(docs/**)
```

Ingrid limits her edit to the rules that carry a path. A `Glob` rule in `--allowedTools` is also accepted without warning.